# Code review: a managed sandbox policy for Claude Code

A teammate proposes this `managed-settings.json`, meant to make Claude Code's Bash sandbox mandatory on managed machines. Their build script, `./build.sh`, writes to `/tmp/build`.

```json
{
  "sandbox": {
    "enabled": true,
    "autoAllowBashIfSandboxed": true,
    "excludedCommands": ["./build.sh *"]
  }
}
```

**Comment 1: the sandbox isn't required yet.** `failIfUnavailable` is missing and defaults to `false`. Set it to `true` so that Claude Code exits with an error at startup when the platform lacks sandbox support or the dependency check fails. Note two consequences before rollout. On an unsupported platform, Claude Code won't start at all. In an Anthropic-hosted environment, it can still start and run commands unsandboxed despite the key. Any settings file accepts the key, with limits on project and local ones, and managed settings suit this goal.

**Comment 2: the no-prompt pairing is right, but check the location.** `enabled` plus `autoAllowBashIfSandboxed` keeps the sandbox on and skips the prompt for most sandboxed commands. For managed settings, the second key belongs in the `sandbox` block of the highest-ranked managed source.

**Comment 3: drop the exclusion.** `excludedCommands` holds patterns for commands that run outside the sandbox, such as tools that don't work under it, and it excludes nothing by default. It provides no security boundary. A listed command goes through the regular permission flow, yet it can run with the user's own access to files, credentials, and hosts. Since this script only needs one output directory, `filesystem.allowWrite` solves the problem and leaves it sandboxed.

Suggested revision:

```json
{
  "sandbox": {
    "enabled": true,
    "failIfUnavailable": true,
    "autoAllowBashIfSandboxed": true,
    "filesystem": {
      "allowWrite": ["/tmp/build"]
    }
  }
}
```